A sports league's staff portal caches each plugin's access rules and refreshes them when the plugin's last-modified time moves. After the scouting team is granted a plugin, the portal stays stale. A second grant, using a team ID copied from an old spreadsheet, fails with `404`.

Both symptoms match how the Plugins API (Claude Enterprise only; Enterprise Admin API key with `write:plugins`) sets installation settings through `POST /v1/organizations/plugins/{plugin_id}/installation_settings/{target}`. The change does not alter the plugin's `updated_at`, so that field cannot signal new access rules. The change is recorded on the Activity Feed, and the current rules can be read with `GET /v1/organizations/plugins/{plugin_id}/installation_settings`.

As for the failed grant, a group target must be a group the organization can see in `GET /v1/organizations/rbac_groups` (scope `read:rbac_groups`); otherwise the request returns `404`. The portal should take `rbac_group_` IDs from that list.